**Q: How many failed deliveries before Managed Agents shuts off my webhook endpoint? One event type keeps crashing my handler and I'm worried about hitting the limit.**

There's no count to hit. This auto-disable trigger depends on duration: the endpoint has to fail continuously for a sustained period. When that happens, `disabled_reason` becomes:

```
auto-disabled after sustained delivery failures
```

Any single `2xx` response resets the window, so one flaky event can't take the endpoint down, and successful deliveries of your other event types keep resetting it. Fix the crash anyway, since each failing event is dropped after up to three attempts. If the endpoint does get disabled this way, you can reverse it from the Console.